A meal-planning app built on the Claude API scores poorly on its test set of dietary requests. For a month its developer has only reworded the system prompt, assuming nothing else can be tuned.

The `/claude-api hillclimb` workflow improves a Claude-powered app against a fixed eval by repeating a loop: run the eval, read the failures, change something, run again. Before the loop starts, it asks which part of the app to iterate on. The choices include:

- the system prompt
- a skill or instruction file the agent reads
- tool descriptions
- model choice or API parameters (`effort`, `thinking`, `max_tokens`)
- the agent loop or harness code itself
- all of the above, meaning whatever moves the target

The recorded answer defines what gets edited each round. This developer can open up the recipe-search tool's description and `effort` alongside the prompt, and also names anything that must be left alone.